**My Java code looks for `archived_at` on the result of archiving an agent, like the Python example does. Is the field named differently?**

Yes, the casing follows each SDK language. When you archive an agent in Claude Managed Agents (beta), the response includes the timestamp of the archive. The field is `archived_at` in the API and in Python, `archivedAt` in Java and PHP, and `ArchivedAt` in C# and Go. In Java, then, look for `archivedAt`.

The Python version, for comparison:

```python
archived = client.beta.agents.archive(agent.id)

print(f"Archived at: {archived.archived_at.isoformat()}")
```

Archiving makes the agent read-only and can't be undone, so don't run it against an agent you still need just to inspect the response.